**Last night's Message Batches job had conversations whose system prompt we rewrote halfway through. I braced for "bound to a different conversation" 400s and got none. Did we get lucky?**

Luck had nothing to do with it. That error comes from the prefix check, which fails when content before a thinking block changed after Claude produced the block. A Message Batches item that leaves `thinking.block_binding.prefix_mismatch_behavior` unset never receives this 400. The API drops the invalid thinking blocks instead, or, on some models, it can let them through.

So a clean batch run doesn't prove that your histories were intact. Your rewritten system prompt still counts as a change. This applies to models with preserved thinking, such as `claude-opus-5-6` and `claude-sonnet-5-6`.